A freelance developer building a booking tool for a photography studio has a verified token and a dictionary of its contents. She now has to tell the server who the caller is and what they may do.

The Model Context Protocol (MCP) Python SDK expects `verify_token` to return an `AccessToken`, filled from the `claims` that `jwt.decode` verified:

```python
scope = claims.get("scope")

return AccessToken(
    token=token,
    client_id=claims.get("client_id") or claims.get("azp") or "",
    scopes=scope.split() if isinstance(scope, str) else [],
    expires_at=int(claims["exp"]),
    resource=MCP_SERVER_URL,
    subject=claims.get("sub"),
    claims=claims,
)
```

The client ID falls back from `client_id` to `azp` to an empty string. A `scope` string is split into a list, and anything else yields no scopes. Setting `resource` to `MCP_SERVER_URL`, the server's URL, relies on `jwt.decode` having already checked that the token's audience is this server.